Expenses that have been incurred but remain unpaid at period end, including AP (accounts payable), payroll and interest, are recorded as accruals. Prepaid expenses, deferred revenue and deferred costs are brought up to date for the period through deferrals, and the fixed asset and intangible schedules supply the periodic depreciation and amortization to book. These are the first three period-end adjustments named by `financial-statements`, a skill in the finance plugin of Anthropic's knowledge-work-plugins GitHub repository.